The CMO Studio plugin, listed in the Claude marketplace for putting apps online from AI agents, includes two parts. One is a connector named Cmo Studio, which connects to studio.cmopartners.co. The other is a component named cmo-studio, written in lowercase with a hyphen, whose description covers cases where a user wants to put an app, website or bot online.